**`is_file_update` and its sibling text editor fields**

`is_file_update` tells whether a file already existed when Claude created it with the text editor of the Claude API code execution tool. It belongs to the create result:

```json
{
  "type": "text_editor_code_execution_create_result",
  "is_file_update": false
}
```

Other operations return other types. `text_editor_code_execution_view_result` contains `file_type`, `content`, `num_lines`, `start_line` and `total_lines`. `text_editor_code_execution_str_replace_result` contains `old_start`, `old_lines`, `new_start`, `new_lines` and `lines`, which is in diff format.